Checking an entry's type before touching its ID is the right order when printing what a Claude Managed Agents session has attached. The reason is that `memory_store` entries carry no `id` to print, and a `continue` statement moves the loop past them. The entries themselves come from the `->data` array returned by `list()` on `$client->beta->sessions->resources`, a beta method of the Claude PHP SDK that takes the session's ID.

```php
foreach ($client->beta->sessions->resources->list($session->id)->data as $entry) {
    if ($entry->type === 'memory_store') {
        continue;
    }
    echo "{$entry->id} {$entry->type}\n";
}
```